**Warning: deployment keys in an app-behavior-only profile**

`forceLoginOrgUUID`, `deploymentMode` and `disableDeploymentModeChooser` each change which settings apply when added to a Claude Desktop managed profile that sets only app-behavior keys, on a device that uses the Enterprise Admin Console. Two of them cut the console off entirely. Setting `deploymentMode` to `3p` or `1p`, or setting `disableDeploymentModeChooser` to `true`, turns the profile into the device's whole configuration, and the device no longer uses the admin console.